**Worked example: extracting entities and relations from Apollo articles**

The Claude Cookbook knowledge graph guide runs six Wikipedia summaries about the Apollo program through `claude-haiku-5-5`, one call per document. That single call does the work of two classical stages: named-entity recognition, which labels spans of text (PERSON, ORG, LOC), and relation extraction, which assigns relation types to pairs of spans. Each traditionally needed its own labeled data per domain.

The output shape is a set of Pydantic models, passed through the structured outputs feature of the Anthropic Python SDK.

```python
EntityType = Literal["PERSON", "ORGANIZATION", "LOCATION", "EVENT", "ARTIFACT"]

class Entity(BaseModel):
    name: str
    type: EntityType
    description: str

class Relation(BaseModel):
    source: str
    predicate: str
    target: str

class ExtractedGraph(BaseModel):
    entities: list[Entity]
    relations: list[Relation]
```

The prompt places the article between `<document>` tags and gives four guidelines. Only entities central to the document are extracted, and incidental mentions are skipped. Every entity gets a one-sentence description grounded in that document, which is used later to tell similarly named entities apart. Predicates are short verb phrases such as "commanded", "launched from" or "part of". Both ends of each relation must be entities that were extracted.

The guide's run produced these counts:

| Document | Entities | Relations |
|---|---|---|
| Apollo program | 7 | 6 |
| Apollo 11 | 7 | 6 |
| Neil Armstrong | 3 | 3 |
| Saturn V | 6 | 6 |
| Buzz Aldrin | 8 | 10 |
| Kennedy Space Center | 9 | 13 |

The totals were 40 raw entities and 44 raw relations. They are called raw because one real-world entity can still occur under different names: "Edwin Aldrin" and "Buzz Aldrin" were both listed as PERSON. Merging such variants is entity resolution, the stage that follows extraction.